**Availability and eligibility: two properties of Claude's memory tool compared**

Developers evaluating the memory tool on Claude Platform meet two status words that answer different questions. The memory tool gives Claude a set of files under `/memories` that persist between conversations, with the application carrying out each file operation that Claude requests.

*Available* describes where the tool runs. Its status on the Messages API is Available, and the model coverage is all Claude models. That one entry holds for the Claude API and equally for the Amazon, Google Cloud and Microsoft platforms, so support has no platform-specific variants.

*Eligible* describes data handling. The tool is eligible for zero data retention (ZDR) and it is eligible for HIPAA, which means an application bound by both requirements can adopt it. The ZDR status carries a qualifier: restrictions apply to a group of models called Covered Models.

| Property | Value | Does the choice of model matter? |
| --- | --- | --- |
| Messages API support | Available | No, all models are included |
| Zero data retention | Eligible | Yes, restrictions apply to Covered Models |
| HIPAA | Eligible | No model qualifier is attached to this status |

The difference shows up when a model is selected. Both `claude-opus-5-5` and `claude-haiku-4-5-20251001` can use the memory tool, as can every other Claude model. That fact settles availability only. A developer who intends to depend on zero data retention has a second step, which is to find out whether the selected model belongs to the Covered Models, since the tool's ZDR eligibility is restricted for them.